**Do I have to repeat the environment's config hash every time I open a Claude Managed Agents session from Ruby?**

No. A session references both the environment and the agent by ID, and both must already exist. With `agent` returned by `client.beta.agents.create` and `environment` returned by `client.beta.environments.create`, the call looks like this:

```ruby
session = client.beta.sessions.create(
  agent: {type: "agent", id: agent.id, version: agent.version},
  environment_id: environment.id,
  async_tools: {type: "enabled"},
  title: "Quickstart session"
)
puts "Session ID: #{session.id}"
```

The `agent:` hash carries the type `"agent"`, the ID and the version. `environment_id:` takes only the environment's ID, so the configuration stays on the environment object. The example also passes `async_tools: {type: "enabled"}` and a `title:` string that labels the session.